**MCP Inspector**

The MCP Inspector is the reference developer tool for testing and debugging Model Context Protocol (MCP) servers. It is distributed as one package, `@modelcontextprotocol/inspector`, and that package puts three clients behind a single binary. The Web client is a graphical inspector in the browser, the CLI client is scriptable and machine-readable, and the TUI client is an interactive terminal interface. A developer chooses among them with a flag on the same command.

```bash
npx @modelcontextprotocol/inspector        # Web
npx @modelcontextprotocol/inspector --cli  # CLI
npx @modelcontextprotocol/inspector --tui  # TUI
```